Header handling on a TLS-intercepting forward proxy depends partly on what it inspects in a Claude Enterprise MCP tunnel deployment. Two rules never vary: logs must omit `Authorization`, and requests from the setup component to `api.anthropic.com` must keep `anthropic-beta` intact. A further rule arrives only with inspection of all connections. Traffic to the relay hostnames, `elm.relay.anthropic.com` and `maple.relay.anthropic.com`, then needs `Authorization` and the `X-Relay-*` headers left unmodified.